**Claude Approvals: scopes for turning it off**

Claude Approvals is a check on GitHub pull requests that reports who still has to approve. It can be turned off at three scopes: one repository, a GitHub organization, or the whole Claude organization. The method depends on the scope. A single repository can be handled by deleting its policy files, and by excluding it from the organization policy if one exists. The two organization scopes use **Organization settings > Claude Ship** and take an Owner role or the Claude Ship Admin permission.